`invalid_request_error` with status 400 is what the Claude API returns when a follow-up message closes a mixed tool turn too early:

```text
`web_fetch` tool use with id `srvtoolu_01HxbWnMRmbWyMfUtJKC45rA` was found without a corresponding `web_fetch_tool_result` block
```

A mixed turn is one where Claude called an Anthropic-run server tool and one of your client tools together. Any block placed after your `tool_result` blocks, text included, is read as the end of the assistant turn. A server tool that Claude called directly then stays unresolved, which produces this error.